**Q: New here, and I mostly use Claude Code through the VS Code extension. Where do I see which skills or MCP servers use up my plan, and the tips for cutting back?**

Open the Account & usage dialog in the extension. On a Pro, Max, Ultra, Team, or Enterprise plan, it shows the attribution shares (percentages of recent usage for skills, subagents, plugins, and individual MCP servers) and the recommendations (suggested changes). A Day and Week toggle switches the time window.

One piece is missing compared with the `/usage` command at the Claude Code prompt: the dialog leaves out the Loops rows, which list the heaviest `/loop` and other session-scoped scheduled tasks that ran recently in terminal sessions.